Months ago the owner of a translation agency's Claude Enterprise organization linked the company Slack workspace, and people have adjusted Claude's workspace-wide settings since then. A developer now wants those settings in the Terraform repository.

The fit is the `anthropic_beta_claude_tag_slack_workspace` resource in Anthropic's Terraform provider. It manages the Claude Tag settings of a workspace that is already set up, such as one an organization owner connected.

Because values are already stored, the developer has two safe options: write every setting that should survive into `settings`, or import the workspace. A short block with a single value is dangerous here. The workspace's first apply clears stored settings that `settings` leaves out, they can't be restored, and losing them can turn Claude on or off. The resource calls the Claude Tag API, which is in beta and available to Claude Enterprise organizations only.